**Where audio, video and share settings live (Zoom Video SDK for Linux)**

Audio, video and share settings each have a helper of their own in the Zoom Video SDK for Linux, three in total. For audio settings the getter is `getAudioSettingHelper`, which leads to `IZoomVideoSDKAudioSettingHelper`. For video settings, `getVideoSettingHelper` leads to `IZoomVideoSDKVideoSettingHelper`, and for share settings, `getShareSettingHelper` leads to `IZoomVideoSDKShareSettingHelper`. The Zoom plugin's video-sdk skill groups these under the name Settings Helpers.